Claude has finished replying, yet the busy marker on Kwame's iTerm2 tab is still showing. Kwame, a site reliability engineer, suspects a glitch and is about to restart the session.

This is expected behavior for Claude Code's terminal progress indicator, which the `terminalProgressBarEnabled` setting controls. The indicator tracks whether the session is busy, and the end of a turn doesn't always mean the session is idle. It stays visible after the turn ends while background subagents or dynamic workflows are still running. Once the session is idle, it clears.

Kwame can therefore leave the session alone and watch the tab from another window until the marker disappears. Claude Code reports this state only in ConEmu, Ghostty 1.2.0 or later, and iTerm2 3.6.6 or later. The setting defaults to `true`, and `false` stops the reporting.